Comparing the cost, quality and investment value of renovation materials is easier when the options are grouped by material category in a spreadsheet, so that is the format to request. The rest of the request covers the look itself: name the style shown in the saved images, describe its defining traits, and locate purchasable materials. Together these make up the task description to give Claude when converting design inspiration into a renovation plan.